**"Somewhere quiet by the sea, under four hours away"**

Guests of a hotel group can now type a sentence like that into the group's app. Claude reads it, and the screen fills with matching properties from the group's own inventory and nothing else. An engineer worries that accepting free-form sentences automatically puts the feature in the more open category.

It does not. Claude Platform classifies offerings as promptable or non-promptable by what end customers can do, and travel search is a typical non-promptable example. End customers describe a trip in their own words, but what they get back is hotels or flights from the developer's inventory. The reason for the classification is limited output. The engineer confirms that every response consists of inventory results and classifies the feature as non-promptable. A travel product that returns something else is judged on what its own end customers can do.